When a Claude Managed Agents memory store holds duplicate or stale entries, a process exists to reorganize it. The process takes the existing store and past session transcripts as input. It writes an output memory store that merges the duplicates, replaces the stale entries, and surfaces new insights. Trying it takes an access request, and calls to its endpoints need the `dreaming-2026-04-21` beta header. The process is called a dream, and the feature, Dreams, arrived in research preview on May 6, 2026.